**Monitoring live traffic for invalid thinking blocks**

Keeping live Claude API conversations running after their history changes involves two habits: recording each rejection and recovering from it programmatically. The rejection in question is the 400 saying that a thinking block is bound to a different conversation, seen on models with preserved thinking like `claude-fable-5-1`. Errors alone may not reveal every failure, though. An invalid block can get through to Claude, and spotting that requires monitoring production traffic. This situation arises when requests give no value for `prefix_mismatch_behavior`, the option enabled by the `thinking-binding-controls-2026-08-01` beta header.